Sam, an embedded developer, runs a verbose firmware build that succeeds but prints about 80,000 characters, including warnings he wants reviewed. Claude gets a short preview and has to dig through a saved file each time.

Claude Code's `bashOutputMaxChars` setting controls how many characters of a valid Bash result, such as a command that exits 0, Claude receives inline. The default is roughly 30,000 and the maximum is 128,000. Setting `bashOutputMaxChars` to 100,000 characters lets Claude see Sam's whole build log directly, and it helps equally with a full test-suite log.

One interaction matters if Sam has also set the `BASH_MAX_OUTPUT_LENGTH` variable, which is the one to raise for failed commands outside cloud sessions. When both are set, `bashOutputMaxChars` overrides the variable.